Thinking before the first output delays the moment at which a user sees anything from a Claude model. This holds even if the model has a shorter time to first token (TTFT), the wait until its first token is produced. When comparing models on the Claude API, a candidate that opens with thinking can win on TTFT and still give a later first visible output. TTFT alone therefore does not settle which model shows its reply first.